**Two ways to estimate a run in the single-agent-loop-kit: probe versus baseline**

The skill in Anthropic's single-agent-loop-kit uses one script, `estimate.py`, to predict token use for eval runs. It feeds the script from two different variants at two different stages. In both commands, the flow dir is the folder that holds the eval's results.

| | From the probe | From the baseline |
| --- | --- | --- |
| When | Before the first full run | For every run after it |
| Data behind it | Two tasks | Every task |
| Reps | Two of the cheapest task, one of the heaviest | Two or three per task |
| Accuracy | Rests on two tasks and a count of heavy ones | Far closer than the probe |

**The probe estimate.** The variant `probe` holds the cheapest task and the one expected to be heaviest, drawn from the agent that the inventory's `context_read` column shows reading the most. The value `k` counts the tasks expected to be like the heavy one.

```bash
python3 <skill folder>/scripts/estimate.py <flow dir> probe --tasks <n> --reps <r> --heavy <k>
```

Claude gives the person the full range as well as the likely figure, states what the estimate rests on, and needs a yes before running the baseline. The caution exists because one light task scaled up can come out several times too low.

**The baseline estimate.** The variant `baseline` is the unchanged system, repeated because one rep says nothing about chance movement in the score. Its model, commit, arguments, and start and end time are recorded next to the results, which outlast the session.

```bash
estimate.py <flow dir> baseline --reps <r>
```

After the baseline, `PLAN.md` lists the tokens actually used next to the earlier estimate, together with tasks complete, per-task latency, tokens and model calls, and the noise band between reps.